`AsyncAnthropic` and the other `Async*` platform clients in the `anthropic` Python SDK 1.x return `AsyncAPIResponse` from `.with_raw_response`, and its body methods must be awaited. The client that the accessor hangs off decides whether the result is sync or async. The enclosing function alone does not settle it. An `await` on the `.with_raw_response` call itself is a second sign that the client is async.

```python
# the await on this call signals an async client
raw = await client.messages.with_raw_response.create(...)
```